**Why model choice comes last when cutting Claude API costs**

A product built on frontier models often reaches a point where growth makes token spend unsustainable. The Claude Cookbook guide "Cost Optimization on the Claude API", published August 9, 2026, addresses that situation. It is an eval-driven guide to running agents on frontier models at production cost, and it applies the Claude API's cost levers one at a time. Its checklist is the one Anthropic's Applied AI team takes builders through to rein in API spend while keeping product quality intact.

Two responses to a rising bill are tempting: moving to a weaker model and narrowing what the AI is asked to do. The guide argues that neither is the defensible solution. Successful teams work on the architecture around the model until they reach the Pareto frontier of intelligence and cost, where neither can improve without giving up some of the other.

The checklist has seven steps, in this order:

1. Preparation before optimizing
2. Prompt caching
3. Input token management
4. Agent-loop efficiency
5. Output token management
6. Batch API
7. Model selection and effort

Step 7 asks for the cheapest tier that still clears the product's quality bar. Swapping models is the easiest of these levers to pull, and it also sets a direct limit on how intelligent the product can be. Placing it at the end lets a team keep its intelligence ceiling while first recovering the dollars that were buying no material gain in performance.